A notice at the start of a local interactive Claude Code session can mean that `.claude/settings.json` or `.claude/settings.local.json` sets an OpenTelemetry variable those files are restricted from controlling, such as `OTEL_EXPORTER_OTLP_ENDPOINT`. The restriction applies from v2.1.282. Some entries may have been ignored, while others may have switched telemetry off. To see which names fall in each category, with no values displayed, run `claude doctor` or the `/status` command.